**Q: I'm new to this and inherited an integration that reads tunnels through the Admin API. Could you show me a curl command so I can try the lookup by hand?**

This request calls Get Tunnel, the Admin API endpoint that returns one MCP tunnel in your organization by ID:

```bash
curl https://api.anthropic.com/v1/organizations/tunnels/$TUNNEL_ID \
    -H 'anthropic-version: 2026-10-21' \
    -H 'anthropic-beta: mcp-tunnels-2026-05-19' \
    -H "Authorization: Bearer $ANTHROPIC_API_KEY"
```

Set `TUNNEL_ID` to the tunnel's ID and `ANTHROPIC_API_KEY` to your credential, which goes in the `Authorization` header as a bearer value. Existing integrations use the `org:manage_tunnels` scope here.

This beta endpoint is deprecated and works only through a migration window before its removal. Its successor is `/v1/tunnels` on the Claude API, which new integrations should use.